A mathematical proof or calculation, a competition-level coding challenge, a comprehensive project plan, a detailed document analysis or a multi-step technical problem is a reason to adjust the Claude app's model menu: raise the effort level, turn on thinking, or do both. A simple question, a request for basic information or a piece of general writing is different. Such everyday work needs no added effort or thinking, lower effort stretches your usage further, and the defaults serve it well.